A dropdown in a car dealership group's admin portal lets staff pick a subsidiary, but every choice returns head office's Claude add-ons. The portal's key has `read:org_audit` and was created for all linked organizations under the parent; the requests simply never say which subsidiary is meant.

Absent any instruction, the Plugins API reads the organization in which the key was created. Any `GET` endpoint accepts an `organization_id` query parameter to select a linked one:

```text
GET /v1/organizations/plugin_marketplaces?organization_id=<organization UUID>
```

The value is the organization UUID displayed in claude.ai's settings, and the `org_`-prefixed form also works. A `read:compliance_org_data` key created for all linked organizations can do the same while the Compliance API is on. A key without an organization of its own has to send the parameter every time, and writes do not accept it. The API is Claude Enterprise only and unavailable where HIPAA readiness is enabled.